**Ambiguous query strings at the Agent Proxy**

Servers don't all interpret certain query strings the same way. A malformed percent escape, a byte greater than `0x7F`, and an unencoded `;` or `#` are the cases to reject ahead of any parsing when a rule inspects the query. A rule on one parameter, `service` for example, should additionally reject a query where `service` appears more than once. On Claude Code's self-hosted Agent Proxy, these blocks belong in the request hook, the executable named `request`.